"AI is really good at issue spotting, and humans are not very good at it." The claim concerns contract review, which before large language models meant a lawyer going line by line through a 50-page agreement in Microsoft Word in search of issues and mistakes. The speaker added, "No one could have built this before large language models," referring to his own product. Both remarks come from Scott Stevenson, the CEO and co-founder of Spellbook, as quoted in Anthropic's case study on the legal AI company.